A freight-routing planner streams the model's output through a gateway that closes quiet connections. It worked on Claude Sonnet 5.5, but after the move to Claude Sonnet 5.6, hard routing problems show a blank panel and then disconnect.

The planner requests thinking summaries with `display: "summarized"`, and their timing differs between the two models. Claude Sonnet 5.5 streams each summary while the reasoning is under way. Claude Sonnet 5.6 delivers each one only after the reasoning ends, which leaves a wait. The rest of the response streams as before, and the Claude API reports no error for this difference.

The client needs two updates: a progress indicator for dispatchers during the wait, and timeout settings, including the gateway's, that tolerate it. If live status matters more than the summary, the beta `display: "titles"` option streams short titles in its place.